**An early partner linked while our Linked billing app was in testing and saved a $50 monthly cap. We're live now and they want more headroom. What's the fix?**

The partner can raise the cap or remove it. Going live doesn't clear a spend cap that was saved during testing: it stays in place and keeps limiting what your app can bill that customer each month. What changes is that the testing restrictions end, so the $50 USD maximum no longer applies and removing the cap in the Claude Console becomes possible. It's worth telling former test users that their old cap is still set. Linked billing is part of Claude Platform OAuth, which is in beta.